**Glossary: five terms for Claude prompt cache keep-alive**

**Prefix.** The leading part of a Claude Messages API request that repeats from turn to turn. Prompt caching stores it so that later requests pay less for it.

**Cache read.** The discounted rate for prefix tokens found in the cache. No single figure covers every model. The rate never exceeds a tenth of the input price: Claude Haiku 5.5 charges 0.1x, Claude Opus 5.5 and Claude Sonnet 5.5 charge 0.05x, and Claude Fable 5.1 and Claude Fable 5.2 charge 0.025x.

**Lifetime.** How long an entry lasts. The default is 5 minutes, and a 1-hour duration is available at a higher write price. The 5-minute clock runs from the start of a request, so timing from the end of the response leaves less margin than it appears to.

**Pre-warming request.** A copy of the previous request with `max_tokens` set to 0 and `stream` removed. Its prefix must match the original byte for byte, and it travels with the original headers. If the first request carried an `anthropic-beta` header and the copy lacks it, the beta-gated fields in the body are rejected. The API returns no output, renews the lifetime, and bills little more than a cache read.

**Keep-alive.** Pre-warming requests sent on a schedule during a pause. The first leaves within 4 minutes of the previous request's start, and another follows every 4 minutes until a real turn arrives or the session closes. On Opus 5.5, Sonnet 5.5, Fable 5.1 and Fable 5.2, this can be cheaper than buying the 1-hour duration, depending on how long and how frequent the pauses are. A late keep-alive rescues nothing: after expiry, whichever request comes next writes the prefix again at the cache write price.